Priya, a web developer at a small physiotherapy clinic, wants patients to type appointment notes in plain English and get a nudge on the right day. She has used the Claude API for chat but has never connected it to her own code, and she wants a worked exercise close to her goal.

The tool use project in Claude Academy's "Building with the Claude API" course matches it. The project teaches Claude to set reminders for future dates with custom tools, meaning tools that the developer builds to extend what Claude can do. The target exchange is short. A user says, "Set a reminder for my doctor's appointment. It's a week from Thursday," and Claude answers, "OK, I will remind you." Priya should expect the request to be harder than it sounds, because the project has to address limits in how Claude handles time and reminders.